Pricing for Claude Opus 4.6 is quoted per million tokens, abbreviated MTok. Input costs $5 / MTok and output costs $25 / MTok, so an output token is five times as expensive as an input token. Requests sent through the Batch API receive a 50% discount that covers input and output alike, which works out to $2.50 and $12.50 per million tokens.